When simple requests to Claude Fable 5.2 are slow or expensive, lower the effort level, the setting that governs thinking depth, for those turns. Prompt wording is not a dependable substitute. A line like "answer directly without deliberating" usually works on Claude Fable 5.1, but Anthropic's tests found that Claude Fable 5.2 kept thinking despite such a line from `medium` effort upward. From `high` upward, thinking precedes nearly all of its replies.